Before closing her laptop each evening, the developer of a dog-grooming salon's booking assistant pastes the day's conversations into a text file. She is afraid that a chat disappears once it goes quiet.

Her assistant runs on Claude Managed Agents, a beta feature on the Claude API and Claude Platform on AWS, where nothing of that kind happens. Conversations take place in sessions, and sessions are stateful resources: the transcript of each one persists until the developer deletes it. The text file guards against a loss that will not occur without her action.

The reverse is true as well. A transcript that she no longer wants remains stored until she deletes it. Managed Agents is not eligible for zero data retention (ZDR), except for self-hosted Managed Agents under Legacy ZDR.